**`client.beta.agents.create` (Python SDK)**

`client.beta.agents.create` creates a managed agent on Claude Platform from a `name`, a `model`, a `system` prompt and a `tools` array. The agent it returns is reusable: create it once and run it across many sessions, each session being a single run. This example uses `claude-opus-5` and the agent toolset, Anthropic's bundled file, bash and web tools:

```python
import anthropic

client = anthropic.Anthropic()

agent = client.beta.agents.create(
    name="Line Counter",
    model="claude-opus-5",
    system="You are a helpful agent that completes small file tasks.",
    tools=[
        {"type": "agent_toolset_20260401", "default_config": {"enabled": True}}
    ],
)
```